Mrs. Okafor runs evening cooking classes online and likes to call on students by asking them to turn their microphones on. Students say they never see her request. Her nephew, who built the class website, goes looking for the cause.

The site uses the Zoom Video SDK for Web, which fires `host-ask-unmute-audio` when the host asks the current user to unmute. The payload has a `reason` field. His code had no listener for the event, so the page displayed nothing. The event-handling guide in the Zoom plugin, a partner-built Claude plugin, responds by logging the reason and showing an unmute prompt:

```javascript
// Host asks you to unmute
client.on('host-ask-unmute-audio', (payload) => {
  console.log('Host requested unmute:', payload.reason);
  showUnmutePrompt();
});
```

He adds the listener and has `showUnmutePrompt()` display a prompt to the student. The guide lists this event among the audio events it treats as critical.